Features Overview is a good first stop when planning a project on Claude Platform. For each feature in its list, the page says what the feature is for and where it is available. The first detail helps a developer match a need to a feature, and the second shows whether that feature can be used in the intended place. Its URL is `https://platform.claude.com/docs/en/build-with-claude/overview.md`.